An admin who attached the wrong encryption key to a Claude Platform workspace can't correct it in place, because neither detaching nor swapping is available. The fix is a new workspace that uses the intended key. If the goal is only fresh key material under the key that is already attached, the existing workspace can stay, since rotation within one key is supported. These rules apply to the customer-managed key (CMEK), the key that the organization holds in its own key management service for Anthropic to encrypt its data with.